The shared development VM at a small game studio slowed to a crawl on Tuesday night, and Ifeoma, who looks after it, wants to know who was working on it. Several teammates reach the VM from the Claude app on their laptops, while others log in from an ordinary terminal.

Those teammates are using Claude Desktop's SSH sessions, which run Claude Code on a remote machine. The place to find out who connected is the SSH server's log on the remote machine, so Ifeoma reads that log on the VM and looks at Tuesday night's logins.

A login from Claude Desktop looks like a login from a terminal in that log. Not every line is a person arriving, either: connections that close before any login can be Desktop's tests of the SSH port.